**How do I file a request for a higher Claude limit on a member's behalf?**

*I'm building an internal bot and assumed I could POST to `spend_limit_increase_requests` when a colleague asks for more.*

The Claude Enterprise Spend Limits API can't create those requests. A spend limit increase request comes into existence when the member clicks **Request more usage** in claude.ai.

What the API gives you is the admin side: list requests, fetch one by ID, and approve or deny each. Your bot can point the colleague to that button in claude.ai and then handle the resulting request. If the goal is simply to raise someone's limit, an admin key with the `write:spend_limits` scope can set a per-user override with `POST /v1/organizations/spend_limits`.